**Briefing: legal-builder-hub's allowlist for an in-house team that ships a product**

*Subject.* The `legal-builder-hub` plugin from anthropics/claude-for-legal installs community legal skills, and its `cold-start-interview` skill writes `allowlist.yaml`, the file that controls which skills may be fetched.

*What to bring.* The skill asks whether the team has a list of watched registries or an allowlist/blocklist of sources. Pasted text and file paths both work, and "no" adds the default. When a file is uploaded, the skill pulls out the registry URLs and allowlist/blocklist entries, confirms them, writes `allowlist.yaml` and summarizes the result in the profile.

*File structure.* The schema is in `skill-installer/references/allowlist.md` and has five fields:

- `mode:` is `restrictive` or `permissive`.
- `registries:` holds what the user provided plus the default.
- `publishers:` holds GitHub owners or orgs that the user named or that own the trusted registries.
- `connectors:` holds approved MCP server URLs.
- `licenses:` is seeded from the deployment context.

A human-readable summary goes in the profile's `## Sources I trust` section.

*Mode.* For in-house teams, as for midsize and large firms and government, the skill keeps the fail-closed default, `restrictive`, which refuses unknown sources until they are added. It confirms the choice every time and may not write `permissive` without explicit consent.

*Licenses.* Choosing Product-embedding seeds the same licenses as Personal and places this comment first in the file:

```
## License review required before shipping — anything not on this list needs legal sign-off.
```

GPL and AGPL are excluded on purpose, because the skill holds that strong copyleft creates obligations needing legal review before shipping. They can be added only by a deliberate edit.